On Monday, a team lead at a recipe app company used claude.ai to give Claude access to `acme/web` for work in Slack. On Tuesday it was gone. The nightly job had pushed its stored list, which lacked that entry.

Both edits touched the same Claude Tag Bundle, which gives Claude GitHub access wherever it is attached in Slack. When its repository lists change both in claude.ai and through the Claude Tag API (beta, Claude Enterprise organizations only), the later change wins. An update replaces each list it sends, so omitted entries are removed. A later edit in claude.ai would win over the job in the same way.

The job should read the lists first, then send every entry to keep. In Python:

```python
client = anthropic.Anthropic()

result = client.beta.organization.claude_tag.bundles.repositories.update(
    "capp_011CZkZjLP1cWxj5EtMmdgbq",
    repositories=["acme-labs/*", "acme/api", "acme/web"],
)
```

An entry added in claude.ai after the read is still removed.